**We handle a lot of people coming and going in our Ideals data room, and I heard the Claude plugin can both add and remove users and also handle groups. Did I get that right?**

You heard correctly. The Ideals plugin's page in the Claude marketplace names managing users as one of the things it does, and its tool list has five entries for users and groups. For people, there are `add_users_to_project` and `delete_users`. For groups, there are `create_group`, `delete_groups` and `get_group_details`. Judging by those names, Claude can bring users into an Ideals project and remove them, and it can create a group, delete groups, or look up a group's details. The listing says all of this happens through natural conversation in Claude, without switching to another tool.